**Decision guide: when and how to send `self-hosted-files-2026-12-09`**

A beta is an identifier that a request carries to use a feature that needs it. On a self-hosted Claude Managed Agents server, where the Files API is in preview, the one for files is `self-hosted-files-2026-12-09`. Three questions settle its use.

**Where is the request going?**
Send the beta to your own server and nowhere else. The hosted service refuses it, so an application that talks to both has to add it only on the self-hosted path.

**What does the request do?**
Include the beta whenever a request uploads, lists, reads, downloads, or uses a file. Without it, your server responds with a `400` error. An upload is otherwise made the same way as on the hosted service.

File events need the beta in the `anthropic-beta` header as well. One of them is `session.files_synced`, which the server emits once it has finished copying the outputs of a turn. These events are in preview and may change.

**Which client sends it?**

| Client | How to send the beta | Session requests |
|---|---|---|
| cURL | Add it to the `anthropic-beta` header | Listing file events takes `managed-agents-2026-04-01` too |
| SDK | Pass it on each call, and don't set it once on the client | Session calls add the Managed Agents beta for you |
| `ant` CLI | Pass it with `--beta` | Also pass `--beta managed-agents-2026-04-01` |

The CLI and SDK differ on sessions: an `ant` session command needs both `--beta` values written out, while the SDK supplies the Managed Agents one.